The Modal self-hosted sandbox demo in Anthropic's claude-quickstarts repository (`managed-agents/self-hosted-sandboxes/modal`) runs managed-agent sessions in Modal Sandboxes, one Sandbox per session, started by a webhook. The demo has two images, and both of them pin the `anthropic` Python SDK to the same version range, which starts at 2.0.0 and stops below version 3:

```
anthropic>=2.0.0,<3
```